**Q: No code, please. Is there a button somewhere in claude.ai that gives me a file of our organization's events, and will people's chats be in it?**

There is: the audit log export. In claude.ai, open **Organization settings** and go to the **Data and privacy** page. Owners and primary owners can download a CSV of organization events from there.

Chats won't be in it. The export has three limits to know about:

- Its lookback window is capped.
- A CSV download is the only form it comes in.
- It has no access to chat, file, or project content.

The export is its own feature, separate from the Claude Compliance API. For Claude Enterprise organizations, the Compliance API is what reaches claude.ai chats, files, and projects, using a Compliance Access Key.